Earlier in a conversation, a civil rights clinic professor mentioned his school's name and a practice area he was only considering. Now he starts setup and wonders whether those remarks, or his older chats with Claude, will end up in the clinic's configuration.

They won't without his say. The `cold-start-interview` skill in Anthropic's legal-clinic plugin (claude-for-legal on GitHub) builds a fresh clinic profile from two inputs: the attorney's answers, and documents uploaded during the interview, namely the handbook, filing guides, local rules, intake forms and example case files. It does not read personal Claude history, other conversations or the CLAUDE.md in the home directory.

For something relevant said earlier in the same conversation, such as a school or practice area, the skill tells Claude to ask before folding it in. Nothing is added to the configuration unless the attorney types or approves it.